Adding an overload is usually not a breaking change in the Anthropic SDK for C#, but altering an existing public signature is one, including in cases that the `detect-breaking-changes` check misses. Code is public only on purpose: it stays `internal` otherwise, and types are `sealed` unless meant to be inherited. So that tests can reach internal code, three projects (`Anthropic`, `Anthropic.Bedrock` and `Anthropic.Mcp`) give the test project `InternalsVisibleTo`. These rules are among the style notes in CLAUDE.md, the contributor guide for anthropics/anthropic-sdk-csharp.